`/code-review` is a command that you enter in the prompt box of the Code tab in the Claude Desktop app. It has Claude review your changes before you commit them. Once the review completes, its findings arrive in the conversation. Whatever the session type, you can follow up in the prompt box by asking Claude to fix what the review found.

```
/code-review
```